**Welcome letter: how our team sends bulk work to Claude**

Dear new colleague,

Much of our Claude traffic has nobody waiting on the other end, so we send it through the Message Batches API (`POST /v1/messages/batches`). It takes ordinary Messages API requests, processes them asynchronously, and charges 50% of standard prices on all token usage. What we give up is an immediate answer: most batches are done within 1 hour, and the maximum is 24 hours.

Our jobs use the TypeScript SDK, `@anthropic-ai/sdk`, and all of them make three moves. They submit with `client.messages.batches.create({ requests })`. They call `client.messages.batches.retrieve(id)` repeatedly until `processing_status` reads `"ended"`. Then they collect the outcomes from `client.messages.batches.results(id)`.

The shape of a request surprises most newcomers. Each entry in `requests` has a `custom_id`, which is a label that you choose, and a `params` object. The Messages API parameters go inside `params`, so every request names its own `model`, `max_tokens` and `messages`:

```typescript
import Anthropic from "@anthropic-ai/sdk";

const client = new Anthropic();

const messageBatch = await client.messages.batches.create({
  requests: [
    {
      custom_id: "recipe-17",
      params: {
        model: "claude-opus-5-6",
        max_tokens: 16000,
        messages: [
          { role: "user", content: "Rewrite this recipe for beginners: ..." },
        ],
      },
    },
  ],
});
```

When someone asks how a job is going, look at `request_counts` on the retrieved batch. During polling we log `request_counts.processing`. After the batch has ended we report `request_counts.succeeded` and `request_counts.errored` as the summary of the run.

Try a batch of two or three requests this week, and bring your questions to the team channel.